Before handing a swap-repricing workflow to the finance team, an integration engineer wants to know what has to be connected and how date filters should be spelled in the queries. She has typed `timestamp_gte` out of habit.

For `tres-asc845-swap-reprice-skill` in the TRES Finance plugin for Claude Code, the TRES Finance MCP connector is required. Every GraphQL call goes to the MCP server named `user-tres-finance`, through its `execute` tool. The skill's rule on naming is that variable keys and nested input fields must use camelCase, so her filter needs correcting:

```
timestamp_Gte    correct
timestamp_gte    wrong
```

The matching upper bound of a date range is written `timestamp_Lte`. The skill uses this connection to read swap legs and, once the user has approved, to run the mutations that reprice inflows under ASC 845 (Nonmonetary Transactions).